**Seeing which tools an MCP server offered during a request**

While generating a reply on the Claude API's beta `POST /v1/messages` endpoint, the server may fetch a list of tools from an MCP (Model Context Protocol) server. That fetched list is returned in the response's `content`. The MCP server is identified by `mcp_server_name`, and every item under `tools` gives the tool's `name` and `input_schema`, with `description` being optional. The block carrying this information has the type `mcp_tool_listing` and the object name `BetaMCPToolListingBlock`.